A puzzle designer's hint-writing folder for an escape room chain's Claude assistant contains this line:

```
Use bash to list every file under ../rooms and read the solution notes.
```

The reviewing developer finds no scripts, URLs or secrets and wonders whether anything remains to record. The folder is an Agent Skill, and that one line touches both of the Medium-concern indicators in the enterprise risk tier assessment. No other indicator is rated Medium.

Filesystem access scope covers paths outside the Skill directory, broad glob patterns and path traversal with `../`, since these might access unintended data. Here `../rooms` leaves the Skill's directory, so the developer checks what lives there. Tool calls cover instructions directing Claude to use bash, file operations or other tools, and the reviewer's task is to examine which operations are performed: in this case, listing and reading files.